An admin adding Amplitude to Claude Tag through sign-in doesn't fill in the allowed host by hand, because the connect form sets it automatically. The host it picks is the MCP server that the sign-in gives Claude access to, and the admin can read its address on the **Sign in to Amplitude as Claude** option before signing in. That address, which serves Amplitude's US data center, is `https://mcp.amplitude.com/mcp`.